**Mobile browsers and the Zoom Video SDK for web**

Mobile browsers have three listed issues in the Zoom plugin's Video SDK web troubleshooting guide. Screen sharing is limited, and the advice is to use a desktop for sharing. Performance issues are handled by lowering the video quality. Camera switching is done with the `MobileVideoFacingMode` enum, an enumeration the guide names as the solution for that case.